**Marketplace lists on the host don't stop copied hooks**

*Q: Added the marketplace to `blockedMarketplaces` on our SSH server. The plugin's hooks still run in Claude Desktop remote sessions. Why?*

A: Marketplace lists on a host don't cover this case. Neither `blockedMarketplaces` nor `strictKnownMarketplaces` in the host's Claude Code managed settings stops the hooks of a plugin that Claude Desktop copied over from the user's device.

Set `disableSideloadFlags` in those same host settings to stop them:

```json
{
  "disableSideloadFlags": true
}
```

Sessions on that host then load no plugin from the device at all, while hooks set up on the host keep running. The change applies only to sessions that start after it.